A developer who needs the secret for checking Zoom webhook signatures opens Zoom Marketplace, goes to Event Subscriptions and finds the field called Secret Token. According to the webhooks reference of the Zoom plugin for Claude (partner-built, in anthropics/knowledge-work-plugins), the value shown there is the one to assign to the required environment variable `ZOOM_WEBHOOK_SECRET`.